**Same URL, new file, invalid thinking**

Someone replaces the document behind a link that a `claude-mythos-5-2` conversation already references. The request text is identical, but the content before later thinking blocks has changed. An MCP server that now offers different tools has a similar effect, and so does a thinking block that your code omitted, relocated, or restored. These are the suspects when `system`, `tools`, and `messages` look unchanged, yet the Claude API's `input_transformations` array (beta header `thinking-binding-controls-2026-08-01`) shows `prefix_binding_mismatch`.